To evaluate for themselves what is being sent to Claude and what Claude answers, Bedrock customers need a place to keep both the prompts and the completions. Anthropic's advice, listed among its Intermediate Safeguards for API deployments and addressed to customers on Bedrock in particular, is to activate their private S3 bucket and use it for that storage.